The technical director of a web agency is writing a short note to colleagues about tools for their Laravel projects. For one candidate, he wants to include a figure showing how many times it has been installed.

The candidate is Laravel Boost, a Laravel development toolkit MCP server that provides assistance with Artisan commands, Eloquent queries, routing, migrations, and framework-specific code generation. Its listing in the Claude marketplace showed 21,924 installs. The figure appeared on the plugin's page under the label "Installs", next to the install option and a link to view the plugin source. In his note, the director can report it as the install count that the Claude marketplace listing for Laravel Boost showed: 21,924.